At a restaurant's voice ordering kiosk, customers notice a pause before their order appears on screen. The developer has Claude turn each spoken order into JSON, and the description of that JSON covers the chain's entire menu, including breakfast, catering, and seasonal items.

One possible contributor is the size of the schema. JSON outputs, the structured outputs feature set through `output_config.format`, involve a step that happens first: the Claude API compiles the JSON output schema before Claude runs. For a large schema, that compilation can add latency to the request.

The developer can test this by timing the same order against the full schema and against a smaller one. If the difference matters, she can remove the parts this kiosk never uses, such as catering. Schema size then joins the list of things she reviews when the kiosk feels slow.